Claude Code mods are a customization feature that Anthropic announced in its changelog under the title "You can now customize what Claude Code does with mods." According to that announcement, mods are available in Claude Code and let users change how Claude Code behaves. Each mod is a small TypeScript function that runs before, after, or instead of something Claude Code does.